Which cloud can limit a build server to one project? An engineer at an elevator-maintenance software firm asks this while choosing where to run a fault-log summarizer, which will sit in its own workspace beside several others.

On Claude Platform on AWS, identity and access management (IAM) works workspace by workspace. A policy that names a workspace's Amazon Resource Name (ARN) grants or denies access to that workspace, so the build server can be allowed into the summarizer's workspace alone. Two caveats apply: a Claude Console session covers the whole organization, and some Console pages bypass IAM checks.

On Claude Models on Google Cloud (Anthropic managed), IAM roles are granted on the Google Cloud project. A role given to the build server applies to every workspace in that project. Getting a comparable limit there means keeping the other resources in a separate project.